A trainer preparing a workshop deck in Anthropic's style worries that the right typefaces are missing from the system she uses. The `brand-guidelines` skill, one of the example instruction files for Claude in Anthropic's article "How to create Skills" (November 19, 2025), accounts for that. It sets headings, defined as text of 24pt and larger, in Poppins, and it sets body text in Lora. It uses the system-installed versions of those fonts when they are available.

If they are unavailable, the fallback is automatic: Arial for headings and Georgia for body text. For this reason the skill states that no font installation is required and that it works with existing system fonts. It also notes that pre-installing Poppins and Lora in the environment gives the best results, so the trainer should install both beforehand if she can.